"What would it cost if we became huge?" asks an investor in a short-message app for music fans. The developer needs a defensible monthly figure for checking every post at very large scale on an inexpensive model.

Anthropic's content moderation estimate for Claude Haiku 5.5 answers that question. For 1 billion posts per month at 100 characters each, the estimate is $3,610 USD per month. MTok means one million tokens.

- Input: 28,600 MTok at $0.10/MTok is $2,860
- Output: 1,500 MTok at $0.50/MTok is $750
- Total: $2,860 + $750 = $3,610

The token counts assume 1 token per 3.5 characters, 3% of messages flagged and 50 output tokens per flagged message. The developer should tell the investor that the estimate rests on Anthropic's batch processing moderation prompt and that actual costs might differ.